**Our ticket just says "run Opus 4.8 on AWS." I've never touched Claude on AWS before. What do I need to find out before I pick a model ID?**

Find out which of three AWS routes the ticket means, because Claude Opus 4.8 has a different ID on each:

| Route | Model ID |
| :-- | :-- |
| Amazon Bedrock (bedrock-runtime) | `global.anthropic.claude-opus-4-8` |
| Amazon Bedrock | `anthropic.claude-opus-4-8` |
| Claude Platform on AWS | `claude-opus-4-8` |

Both Bedrock IDs carry the `anthropic.` prefix, and the bedrock-runtime one adds `global.` in front of it. Claude Platform on AWS is listed as a separate platform from Bedrock and uses neither prefix. Its ID is the same bare string that the Claude API takes.